A JWT with `sub` equal to `repo:acme-corp/site` will not pass a Claude Platform Workload Identity Federation rule that expects `repo:acme-corp/`, because the subject comparison is exact unless the configured string ends in `*`. Writing `repo:acme-corp/*` accepts it. Capitalization counts as well, so `Repo:acme-corp/site` would still fail. The matcher that behaves this way is `subject_prefix`, found in the federation rule's `match` block.